A dental clinic's appointment assistant keeps one long thread per patient, and its developer is moving it to Claude Opus 5.6 (`claude-opus-5-6`). She plans to rewrite the standing instructions and swap a tool definition for every thread at once, including those already underway.

In Messages API code, those edits touch `system` (Ruby: `system_`; C#, Go: `System`) and `tools` (C#, Go: `Tools`). Any migration step that changes either field belongs in new conversations. Applying it to a conversation that is already running might require dropping the blocks that fail. So she gives new patient threads the revised `system` and `tools`, and leaves open threads as they were.

She also needs the checklist for the model she is leaving, since the steps for reaching Claude Opus 5.6 depend on the starting model. A colleague's list for a different model won't match hers.